**Input tokens have all those multipliers under Priority Tier. Is the output side just as complicated?**

It's much simpler. On the Claude API, an output token counts as 1 token against your Priority Tier output capacity, which is measured in output tokens per minute. There is a single exception: requests using US-only inference (`inference_geo: "us"`) on Claude 4.6 and later models count 1.1 tokens per output token.

So an 800-token reply from Claude Sonnet 4.6 counts as 800 normally and as 880 with `inference_geo: "us"`. The cache read and write multipliers apply to input tokens. Only organizations with an existing commitment have Priority Tier capacity, since service tiers are legacy and commitments are no longer sold.